**Where's the resubmit button? Anthropic didn't approve our Linked billing app and I can't find a way to send it back.**

The Claude Console has no such button. When Anthropic reviews a Linked billing app (part of Claude Platform OAuth, which is in beta) and the status reads **Not approved**, you can't publish the app again yourself. Editing it doesn't help either: you can still change the name, logo, homepage, or redirect URIs, but saving a change doesn't start a new review. The way to get another review is to contact [Anthropic support](https://support.claude.com/en/articles/9015913-how-to-get-support) and ask for one. While you wait, your test users keep their connections, and you can still add and remove people on the **Test users** list.